**I've got a span named just `anthropic.mcp_tool_use` with no tool after it. What happened, and when does this span appear at all?**

On Claude Managed Agents, the tool name is left out of the span name when the connection to the MCP server fails, so check that connection. Normally the OpenTelemetry name is `anthropic.mcp_tool_use <tool>`, with one span for each use of an MCP tool. It appears in three places. In the Anthropic SDK, it covers a tool from an MCP helper that the Messages tool runner or the session tool runner executes. On the Messages API, the tool comes from the MCP connector. The third place is Managed Agents.